**The build failed and the output is enormous**

Tomás maintains the build pipeline at a small game studio. When a nightly build breaks, he selects thousands of lines of output, drops them into Claude Code and asks what went wrong. Each follow-up question seems to eat into his usage.

Claude Code keeps pasted text in context, in full, until the session ends, and the conversation is resent on every turn. Two habits fix his problem. For logs and stack traces, he cuts the text down to the relevant 20 or 30 lines before pasting. For anything large, such as lockfiles, build logs or data dumps, he saves it to disk and mentions its path:

```text
the nightly build failed; check logs/build.log for the cause
```

With a bare path, Claude can open the file and read selectively. An @ prefix would inject the entire file instead.